The director of a regional food bank in the United States has ideas for using AI but nobody on staff who knows how to build them. She is looking for a person to work beside her team.

Claude Corps is Anthropic's program for that gap. It is placing 1,000 early-career fellows in at least 400 US nonprofits, where they build with Claude alongside the staff. Hosts range from large organizations to small, local teams, and they include food banks, art museums, and veteran support organizations. A shorter option was in planning as well. On October 26, 2026, Anthropic said it planned to extend Claude Corps through a partnership with Taproot, which would match nonprofits with experienced pro bono consultants for shorter, project-based work. On that date the Taproot extension was a plan and had not been announced as running.